Ravi's content check skips any request that doesn't declare a length, and it inspects the headers with one tool and the payload with a second. Some uploads pass without ever being examined.

Both habits are mistakes in a request hook for Claude Code's self-hosted Agent Proxy, the executable named `request` that reads each covered request on standard input. A rule that checks bodies must read the body even without a `Content-Length` header, because a chunked body comes without it. After the request line, the hook should read the headers and body it checks with one command, because a later read of standard input can miss them.

Ravi restructures the hook: one read takes the request line, and a single command then consumes the headers and body together, whether or not a length is declared.